A developer at a media agency is designing a database table for an internal catalogue of tools the agency has hooked up to Claude Enterprise. Before naming the table, he wants to know what one record from the lookup actually stands for.

The Get Connector endpoint of the Claude API, `GET /v1/organizations/connectors/{connector_id}`, returns a `BetaConnector` object. It represents a remote MCP server that the organization has added, and it carries `"type": "connector"`. One row in his table therefore means one added server, keyed by `id`. His parser can read `type` to tell the top-level object from nested ones, such as `"type": "directory_connector"` or `"type": "user_actor"`.

Each call must include the header `anthropic-beta: ce-connectors-2026-09-16`. The Connectors API is in beta and limited to Claude Enterprise organizations; it is unavailable to Claude Platform (Claude Console) organizations and to those with HIPAA readiness enabled.